**Quick Slack questions and upcoming launches in `product-legal`**

A lawyer who gets a quick question over Slack can run `/product-legal:is-this-a-problem` for a fast answer that is pattern-matched to their own calibration. That command starts the agent named "Is this a problem?" Triage. Spotting upcoming launches that need legal review is a separate job, done by watching the launch tracker on a schedule, and it falls to Launch Watcher. Both agents ship in the `product-legal` plugin of Claude for Legal, Anthropic's GitHub repository at anthropics/claude-for-legal.